Hardware procurement at a brewery-management software company won't deliver new servers until next year, and the current Kubernetes nodes support neither gVisor nor Kata. The team still wants an agent that runs scripts against batch fermentation data.

Self-hosted Claude Managed Agents has a fallback for this case: sandboxes can run as ordinary containers under `runc`, the standard container runtime. Anthropic recommends a sandboxed runtime, gVisor or Kata, so `runc` is meant for nodes that can run neither.

The trade-off is the kernel. Under `runc`, the commands that agents run share the node's kernel, and a flaw in that kernel can give an agent control of the node and every pod on it. A team that takes this route needs a cluster outside Google Kubernetes Engine (GKE) and nodes that run sandboxes and nothing else.